**The missing appendix number**

A biostatistician, Hannah, asks her lab's research agent for a heterogeneity value from a paper's appendix. The agent read that paper earlier and still knows its main findings, but not this number.

The agent runs on the Claude API with compaction (the `compact_20260112` context edit, beta flag `compact-2026-01-12`), which replaces older turns with a summary. Compaction is lossy. The Claude Cookbook (March 20, 2026) probed one such summary for six details. All 3 high-level facts central to the task were preserved, such as the roughly 18-day median lifespan of C. elegans. Of 3 obscure specifics, values from appendix table cells in files the agent had read, 0 were preserved.

Hannah's lab has options. The `instructions` parameter sets a custom summarization prompt, but it replaces the default prompt completely. When the bloat is mostly re-fetchable files, tool-result clearing fits better: it drops old results, and the agent can call the tool again.